A Claude for M365 script can run to the end with no approval card on screen, because its tool, `execute_office_js`, prompts the user only at a step that requires permission. Editing the document under "Ask before edits" is one such step, and searching a mailbox without earlier permission is another. Two Outlook tools, `update_writing_style` and `set_appointment_recurrence`, prompt ahead of each write, while `present_draft_event`, `present_draft_email` and `store_blob` show no prompt at all. In the traces that Claude Enterprise and direct-provider deployments send to their own OpenTelemetry collector, these six are the tools whose `tool.accept_decision` can read `deferred`.